An MCP server is the piece of software that connects Claude to an API. MCP stands for Model Context Protocol. The API can be any API that you have access to, which includes one that your own team built. After the MCP server is in place, Claude can use that API in chat, in Claude Code, and in apps you build with the Claude API.